A developer building a bookkeeping agent wants lean request payloads. Before each new call to the Claude API, her code goes through Claude's previous reply, keeps the visible answer and discards the blocks that hold Claude's reasoning. She is about to migrate the agent to a current Claude model.

Those discarded pieces are thinking blocks, and on current Claude models they should travel back untouched. The rule has two halves. Each assistant turn is appended exactly as the Claude API returned it, with its thinking blocks included. The history is also append-only: new turns go on the end and earlier ones stay as they are.

She drops the filter and stores whole assistant turns. On models with preserved thinking the append-only half carries a penalty: editing an earlier message invalidates every later thinking block, and the request can get a 400 error.